Ravi shares one settings object across his whole tutoring app. It includes the flag that picks up a student's previous conversation. When he passed that object to the call that launches a background process at boot, the call failed at once.

The call was `prewarm()`, the alpha function in TypeScript Agent SDK v0.3.282 or later that starts a spare Claude Code process to be bound to a session later with `claim()`. A spare has no session yet. For that reason the promise from `prewarm()` rejects whenever `options` asks for `resume`, `continue`, or `forkSession`.

Ravi's remedy is to give `prewarm()` its own options, with none of those three requested:

```typescript
const spare = await prewarm({ options: { maxTurns: 3 } });
```